**Q: Cell 3 went down again last night and I'm tired of guessing. What does the Claude for Manufacturing plugin actually look at when I ask what's wrong?**

That question goes to the `breakdown-diagnosis` skill. It reads the sensor window before the failure, the machine's repair history including the notes technicians wrote when closing those tickets, photos of what they can see, and the manufacturer's troubleshooting tree. From those it ranks the likely causes and gives the cheapest test that tells them apart. Safety implications always come first. The skill also drafts the preventive-maintenance change that would stop a repeat. Ask "which machines are hurting us most?" and its batch mode ranks every machine by how much pain it is causing you.